**Printing Claude's text and tool calls in Python (Claude Agent SDK)**

To print Claude's words and the names of the tools it calls, a Python program has to tell messages apart, and then the content blocks inside them. While iterating `async for message in query(prompt="Summarize this project")`, it can apply this test:

```python
if isinstance(message, AssistantMessage):
    for block in message.content:
        if isinstance(block, ToolUseBlock):
            print(block.name)
        elif isinstance(block, TextBlock):
            print(block.text)
```

The end of the loop is recognized with `isinstance(message, ResultMessage)`. All four classes are imported from `claude_agent_sdk`, and the Python Claude Agent SDK's approach throughout is `isinstance()`.